Before an AI assistant creates or changes content, schedules a send, or changes a live program in an Attentive account, it is told to ask the user for confirmation. That instruction comes from the Attentive MCP server, the plugin in the Claude marketplace that links Attentive accounts to Claude and other assistants. A marketer who asks for a send to be scheduled is therefore meant to be asked to confirm it first.